During an on-call shift, Darnell is asked whether a new team's workspace made it onto the company's telemetry destination. He has a terminal, an API key for the Claude API and no wish to write a script.

One curl command to the List Telemetry Destination Workspaces endpoint answers it. With `DESTINATION_ID` set to the destination's `tdst_...` ID and `ANTHROPIC_API_KEY` set to his key, he runs:

```bash
curl https://api.anthropic.com/v1/organizations/telemetry_destinations/$DESTINATION_ID/workspaces \
    -H 'anthropic-version: 2026-10-21' \
    -H "Authorization: Bearer $ANTHROPIC_API_KEY"
```

The key travels as a bearer token in the `Authorization` header. The `anthropic-version` header is optional for this endpoint. Entries come newest first, 20 per page by default, so a recent addition sits near the top of `data`. If the destination's `workspaces.type` is `all`, there is no list and the page is empty.